Facing a plan with many rows, a platform engineer at a property management firm is tired of approving one clean result after another. The single-agent-loop skill in Anthropic's anthropics/single-agent-loop-kit repository lets her, with a long worklist, ask Claude to keep going while results are clean.

A clean change is one that holds, with no task worse in any rep (any repeat of that task) and no route changed on a task the change should not touch. Claude writes that change's check-in to `PLAN.md` and moves on, and in this mode that counts as her decision to keep it. Claude stops and checks in as usual the moment a task gets worse, a route moves on a task the change should not touch, a check is skipped, or a run errors. It never offers this mode before the first change has had a full check-in.